"The Claude Cowork product guide" contains a product matrix that helps readers understand when to use which tool. It assigns chat to conversational drafting, Claude Code to coding, and Claude Cowork to cross-app knowledge work. Claude Cowork is Anthropic's knowledge work agent in the Claude desktop app, and Anthropic published the guide on June 5, 2026.